Two version cutoffs determine which names to type when rolling self-hosted Claude Managed Agents back to an older release:

| Rolling back to | Current name | Name to use |
| --- | --- | --- |
| 0.15.0 or earlier | `cma-server` (Compose service) | `cma-onprem` |
| 0.14.0 or earlier | `cma-server-admin` (command) | `cma-onprem-admin` |

Rollback commands address the old release, so they follow its naming rather than that of the release being left.